**Organization webhook requests started returning 500 after our KMS key became unavailable. Related?**

Very likely, if that key is the customer-managed encryption key of your default workspace. Anthropic stores endpoints for organization webhooks (a Claude API beta under `/v1/organizations/webhooks`) in that workspace. An endpoint depends on your key as soon as the key encrypts any one of its values: `name`, `description`, or signing secret. It doesn't take all three.

For as long as Anthropic can't use the key in your key management service (KMS), deliveries and requests that need it fail, and a failing request usually comes back as a `500`. Deliveries resume once Anthropic can use the key again.